To be safe, a developer at a sports-analytics startup exports the workload's identity token twice, once as a file path and once as a raw value, before provisioning a tunnel to the match-statistics MCP server. The idea is that one can back up the other.

The setup component for MCP tunnels on Claude Platform (research preview) expects a single source. `setup init` authenticates through Workload Identity Federation (WIF), and it reads exactly one of these variables:

- `ANTHROPIC_IDENTITY_TOKEN_FILE`
- `ANTHROPIC_IDENTITY_TOKEN`

The developer keeps whichever suits the runtime and removes the other. Alongside it, `setup init` reads `ANTHROPIC_FEDERATION_RULE_ID`, `ANTHROPIC_ORGANIZATION_ID` and, optionally, `ANTHROPIC_WORKSPACE_ID`.

An Admin API key cannot serve as a fallback either. Every MCP tunnels endpoint requires an access token with the `workspace:manage_tunnels` scope obtained through WIF, and Admin API keys are not accepted.